Starting with a pilot lets an administrator confirm that central settings apply in Claude Code before every developer gets them. Beforehand, review saved settings, prepare the provider or gateway connection, and move over any Claude Code managed settings. Enable sign-in for a pilot group, or pick a few developers if a group isn't possible. Remove the managed settings from their computers, or keep them alongside if some are needed, and send sign-in instructions that same day. Once settings apply, do the same for everyone else. This is how a Claude Desktop third-party (3P) organization adopts Enterprise Admin Console management of Claude Code in the terminal and VS Code.